**Why instinct and published comparisons don't pick your Claude model**

A developer deciding which Claude model should run a prompt often goes on instinct or on a colleague's recommendation. Published comparisons have a limit too, because none of them was run on that developer's own prompt. Real differences in speed, capability, and price exist among Claude's models, yet what they mean for one task shows up only when that task is tested. The test is an eval: count how often each model answers the task correctly, and bring cost into the decision afterward.